A chief financial officer skims many acquisition briefs and reads the top of each one first. One candidate is privately held, and he wants to know which basic facts will appear when there is no stock listing.

The company header of the Corp Dev (corporate development) tear sheet, defined by the tear-sheet skill in the S&P Global plugin in Anthropic's financial-services repository, has these fields:

- Company name, large and bold
- Ticker and exchange, omitted for private companies
- HQ location
- Founded date and employees
- Enterprise value: market cap for public companies, latest valuation for private ones
- Ownership type, such as public, PE-backed (private equity) or founder-led
- Strategic Relevance, one sentence on why the target is attractive to an acquirer

For his private candidate, the header leaves out the ticker and exchange and shows the latest valuation in the enterprise value field.